An attorney in Ohio needs a sworn declaration from a warehouse supervisor. She has read that English trial statements must be in the witness's own words, and she assumes that an American matter leaves her free to have the whole thing ghostwritten in the supervisor's voice.

The deposition-prep skill, part of the litigation-legal plugin in Anthropic's claude-for-legal repository, addresses that assumption. It acknowledges that US depositions, declarations and affidavits follow different rules from PD 57AC, which applies to trial witness statements in England & Wales. It then says that the same discipline applies anyway. The reason it gives concerns credibility: "A declaration in the declarant's voice that the declarant didn't write is a credibility problem at best." By that standard, a ghostwritten text would weaken the supervisor's declaration even though PD 57AC does not govern it.